**Custom tools and traffic forwarding for agent credentials**

Custom tools and traffic forwarding are the two main ways to give an agent built with Claude Code or the Agent SDK authenticated access to services other than the Claude API while the credentials stay out of the agent's reach. In the first, the agent calls an MCP server or custom tool, and the authenticated request is made outside its security boundary. In the second, the agent's traffic passes through a TLS-terminating proxy, which decrypts HTTPS requests, can add credentials, and re-encrypts them. Typical targets are git repositories, databases, and internal APIs.